Adjudicate is the second stage in the workflow of the `fraud-detection` skill (anthropics/healthcare), sitting between Detect and Synthesize. For each finding that requires judgment, which means those from detectors D2, D4, D7 and D13, one agent sets the `status` and `adjudication.reason` fields. Findings from mechanical detectors are confirmed automatically. The stage is allowed to dismiss or downgrade a finding, but it never adds one.